**Buffer results and dump at the end, or write as I go?**

*My plan for a Claude app eval: collect every graded case in a list, then save one tidy file when the loop exits. Any downside?*

One big one. Anything still held in memory disappears if the process dies, so a crash partway through would cost you every case that had already finished. Write each result row to disk as soon as its case completes.

With a line-per-row file like `results.jsonl`, that is a small change in Python:

```python
with open("results.jsonl", "a") as f:
    f.write(json.dumps(row) + "\n")
```

Call this once per completed case. A mid-run failure then leaves the finished work on disk.